A price-comparison assistant for bicycle parts has stalled. Its session on Claude Managed Agents (beta, header `managed-agents-2026-04-01`) emitted a `session.error` event and went back to `idle`, because a web tool setting that the API had accepted earlier was invalid when the session first initialized the tool. The developer's instinct is to discard the conversation and start over.

The same session can continue. Recovery takes three steps:

1. Correct the `web_search` or `web_fetch` setting by updating the session's tools.
2. Update the agent as well, so that new sessions begin with the corrected configuration.
3. Send a new `user.message` event.

The first step repairs the stalled session, and the second keeps later sessions from inheriting the bad setting from the agent definition. The third is needed because the session does not retry after this error; the new message is what resumes the shopper's comparison.